# How to Avoid Error 30308 in a Zoom Cobrowse Demo

Sessions in the Zoom Cobrowse SDK rely on a secure 6-digit PIN to connect the customer, who shares a browser session, with the agent, who views it. A demo can contain more than one PIN-like value, because backend records created before the session starts may hold provisional or debug PINs. The zoom-cobrowse-sdk skill, part of the partner-built Zoom plugin in Anthropic's knowledge-work-plugins repository, gives rules for customer/agent demos that settle which value counts.

1. **Serve the demo over a permitted connection.** The SDK requires HTTPS. Plain HTTP works only on loopback or local development hosts.
2. **Take the PIN from the customer SDK.** Use the value that arrives with the `pincode_updated` event, and treat it as the only user-facing PIN.
3. **Display a single value.** Give it a clear label in the interface, such as **Support PIN**.
4. **Join with the same value.** The PIN shown to the customer is the one to use for agent join.
5. **Keep other PINs out of sight.** Do not expose provisional or debug PINs from backend pre-start records to users.

According to the skill, ignoring the PIN rules in steps 2 to 5 often causes the agent desk to fail with this message and code:

```
Pincode is not found
30308
```

When that failure appears, compare the PIN that the agent entered with the one delivered by `pincode_updated`.